Twenty Claude models can be given file viewing and editing. The Fable models are claude-fable-5-2, claude-fable-5-1 and claude-fable-5. The Mythos models are claude-mythos-5-2, claude-mythos-5-1, claude-mythos-5 and claude-mythos-preview. The Opus models are claude-opus-5-6, claude-opus-5-5, claude-opus-5, claude-opus-4-8, claude-opus-4-7, claude-opus-4-6 and claude-opus-4-5-20251101. The Sonnet models are claude-sonnet-5-6, claude-sonnet-5-5, claude-sonnet-5 and claude-sonnet-4-6. The Haiku models are claude-haiku-5-5 and claude-haiku-4-5-20251001. All of them support the Claude Platform text editor tool.